A language-school app generates a custom reading exercise when a learner taps a button. Wanting a fast response, the developer fires off the instruction first and attaches the listener afterwards, in whatever order the background tasks happen to run.

Claude Managed Agents calls for a fixed order here. A session is one run of the hosted agent, and the runtime code takes three steps:

1. Create the session with `sessions.create()`.
2. Open the session's event stream.
3. Send the kickoff event, with the stream already open.

The kickoff is one of two events, never both. `user.define_outcome` with a rubric is the default when the job is a single deliverable, which fits a reading exercise. `user.message` suits conversational sessions. The developer makes step 3 wait until step 2 has completed, whichever kickoff the app uses.